`GetZVASurveys` and `GetZVATranscripts` are two Report operations in the Zoom Virtual Agent API, where ZVA stands for Zoom Virtual Agent. The first gets ZVA surveys and the second gets ZVA transcripts, both by GET request. The Virtual Agent reference in the partner-built Zoom plugin for Claude gives their paths:

```
GET /virtual_agent/report/surveys       GetZVASurveys
GET /virtual_agent/report/transcripts   GetZVATranscripts
```